Eight interactive widgets make up the set available from one weather plugin for Claude. Three have weather in their names: Weather Forecast, Weather Summary and Multi-Location Weather. Air Quality Index (AQI), Multi-Location Air Quality and Pollutant Breakdown report on the air. Pollen Forecast handles pollen levels, and Fire Risk Index handles wildfire danger. All eight belong to the Tomorrow.io Weather MCP App in the Claude marketplace.